The editor of a trade association's annual report signs off on everything that leaves her team: the text, the figures behind it, and the cover email to members. Her staff want AI help, and her question is how she would see what was altered before it becomes final.

Anthropic says that every edit in Claude for Microsoft 365, its product that puts Claude inside Excel, PowerPoint, Word, and Outlook, is reviewable. It names a mechanism for three of the apps. Edits in Word appear as tracked changes, which mark each alteration. Edits in Excel appear as highlighted cells. Messages in Outlook are drafts that wait. In Anthropic's words, "Nothing goes out or gets saved until you say so."

For the report, that means reading the tracked changes, checking the highlighted cells in the figures, and reading the cover email before someone clicks send.